Extra turns spent looking things up can cancel the tokens saved by a shorter Claude API prompt. A model that once had a manual inline now has to request the parts it needs, and those discovery turns are billed. Anthropic's cookbook workload showed the effect: with the manual reachable only through a tool, accuracy fell while cost merely matched the setup using explicit cache breakpoints. The technique in question is progressive disclosure, and an eval has to confirm whether its smaller prefix yields a cheaper completed task.